**Programmatic tool calling and context-efficient MCP clients**

The Model Context Protocol (MCP) standardizes how AI agents, called clients, connect to the servers that expose tools and data. The client orchestrates those capabilities and manages context. Anthropic's post "Building agents that reach production systems with MCP," dated April 22, 2026, gives client builders two patterns for keeping that context small.

The first pattern, tool search, avoids loading every tool definition upfront and lets the agent search the catalog at runtime. The second, programmatic tool calling, deals with what the tools send back. Results are processed in a code-execution sandbox and are not handed raw to the model. Inside the sandbox the agent can loop over calls, filter what they return and aggregate the results in code. Only the final output enters context.

Anthropic measured the effect in its own testing and reported that programmatic tool calling reduced token usage by roughly 37%. That figure applies to complex multi-step workflows.

The two patterns act on different parts of the exchange: one on tool definitions, the other on tool results. According to Anthropic, they compose naturally across multiple MCP servers, and together they give leaner context, fewer round-trips and faster responses.

Efficient access to tools is separate from knowing what to do with them. Anthropic treats skills as the complement to MCP on this point. MCP supplies access to tools and data from external systems, and skills teach an agent the procedural knowledge of how to use those tools to accomplish real work. In Anthropic's account, the most capable agents use both, and skills are what make MCP servers scale beyond a handful of connections.